A civil rights clinic director has a group of new students who have never written to a client. He wants them to do the writing themselves, and he wants a record of how each is improving. In the legal-clinic plugin from Anthropic's anthropics/claude-for-legal repository, the `client-letter` skill for routine correspondence supports this through the `teach` value of `pedagogy_posture`, a setting in the supervisor's practice-area guide. Under `teach`, the skill tells Claude not to produce the letter. Claude asks the student to draft it, gives feedback, and asks leading questions when the student is stuck. A model paragraph appears only after two attempts, and only for the section the student is stuck on. Claude also tracks what the student got right and wrong so that the supervisor can see progress.